Twinkle Hub, an open data service listed in the Claude marketplace, fetches public records, normalises them and indexes them behind one consistent interface. Its listing explains the problem that this work addresses: public records are scattered across hundreds of agencies, they come in inconsistent formats, and they are often available only as bulk downloads.